**Paused the nightly deployment for a holiday. Can `--force` resume it and ship my change in one go?** *`ant apply` is refusing, though all I did was pause.*

It can ship the change, but it won't resume anything: `--force` doesn't unpause the deployment.

The refusal is expected. `ant apply`, the `ant` CLI command that keeps Claude API resources in sync with files, treats pausing or unpausing a deployment as an edit made outside those files, which blocks the plan. An automatic pause after a failed run counts too.

Before using `--force` to clear the refusal, confirm that nobody made other changes outside the files, because the flag overwrites those along the way. Unpausing is a separate step, and it also counts as an outside edit.